**Briefing: Claude Enterprise per-seat activation credits (June 2026)**

**What was announced.** An entry in Anthropic's Claude changelog dated June 2, 2026 introduced Claude Enterprise per-seat activation credits. Under the promotion, eligible new users of Claude Code and Claude Cowork on usage-based Claude Enterprise plans got $1,000 in usage credits each. The amount was stated per user, so every qualifying person received their own $1,000.

**Who qualified.** The offer covered users whose Claude Enterprise plan was usage-based. Such a user also had to be new to both products in the Enterprise setting: the credits went to people who had used neither Claude Code nor Claude Cowork on a Claude Enterprise plan before. Earlier use of just one of the two on a Claude Enterprise plan meant the condition was not met.

**What triggered the credits.** An eligible user received the $1,000 on sending a first message in Claude Code or in Claude Cowork. A message in either product served as the trigger.

**Dates and ceiling.** Anthropic set the promotion to run from June 2 to July 2, 2026, beginning on the day of the announcement. It covered up to 10,000 seats per organization, and the changelog noted that terms applied.

**What administrators had to do.** No admin setup was needed, because organizations were enrolled in the promotion automatically. The action that released the credits belonged to the individual user, in the form of that first Claude Code or Claude Cowork message.